**Q: My day is constant hopping between Word, Outlook and spreadsheets. If Claude helps me redline a contract, do I have to brief it all over again when I write the cover email?**

A: No. Anthropic's article "Claude for the legal industry" says Claude works directly inside Microsoft Word, Outlook, Excel and PowerPoint and carries context across all four apps. A redline finished in Word doesn't need to be re-explained when it becomes a cover note in Outlook, a closing checklist in Excel or a board summary in PowerPoint. Within Outlook, Claude also triages incoming matter work. It flags contract requests, drafts responses and cover notes, and schedules follow-ups so that nothing piles up.